**Q: Zoom Meeting SDK for Web either hangs or comes up in the wrong language. Why?**

Both symptoms point to a timing problem: `init()` ran before the language had finished loading. The troubleshooting guide in the Zoom plugin from Anthropic's knowledge-work-plugins repository files this under "Language Loading Timeout". Its fix has two parts. Request the language with `ZoomMtg.i18n.load()`, here with `'en-US'`, and then call `ZoomMtg.init()` only from inside the `ZoomMtg.i18n.onLoad()` callback, so initialization waits until the language is ready.

```javascript
ZoomMtg.i18n.load('en-US');
ZoomMtg.i18n.onLoad(() => {
  // ONLY init after language is loaded
  ZoomMtg.init({ ... });
});
```